A designer maintains the look of three products at a software shop, each built on a different library: UI5, UI5 Web Components, and Fundamental Styles. A button looks wrong in one of them, and she needs to know which theme setting that particular component uses. She wants help for her coding agent that reaches down to individual components and applies across all three libraries.

The UI Theme Designer plugin, listed in the Claude plugin marketplace, includes a skill for this kind of question. Of its two bundled skills, the one for the SAP Design System and SAP Fiori design tokens covers theme parameters and component-level parameter usage. The listing names three libraries for that coverage: UI5, UI5 Web Components, and Fundamental Styles. Her button problem is a matter of component-level parameter usage, so it falls within this skill whichever of the three libraries the button comes from.